A freelance executive assistant wants to connect a scheduling app to the Zoom account her client gave her, but she cannot finish authorizing it, while a friend at another company approved the same app without trouble. The zoom-oauth skill in the partner-built Zoom plugin (in the GitHub repository anthropics/knowledge-work-plugins) describes a likely reason: some Zoom accounts require a Marketplace admin to pre-approve an app before users can authorize it. On such an account, the user's next step is to request pre-approval from their admin. The skill adds a second condition. Account-level apps, meaning apps that carry admin scopes, require the appropriate role permissions. If the scheduling app asks for admin scopes, the person authorizing it needs a role that allows that.